**Is there a ready-made prompt structure for a person-with-product image in Nano Banana 2?**

The QuickDesign skill in anthropics/claude-plugins-community gives this compact template, where `@Image1`, `@Image2` and `@Image3` label reference images in submission order:

```
Compose a single photo-realistic <aspect-ratio> frame using <N> reference images.
@Image1 is the subject — keep <face / hair / outfit identifying details> identical to the reference.
@Image2 (and @Image3 if supplied) is the product — render the held / worn item to match
@Image2 EXACTLY: <key textures / colors / stitching / brand text>. Do not invent details.
Scene: <setting>. Pose: <one-sentence action>. Lighting: <natural / studio / etc.>.
ANATOMY GUARD: exactly five fingers per hand, no extra digits, two normal feet,
hands and wrists clearly connected to forearms.
```

It fixes the subject's identity, demands an exact product match, sets scene, pose and lighting, and closes with an anatomy clause. For UGC (user-generated-content style) images, the skill separately says to default to edit-style prompts such as `Edit @Image1: add ...`.